# Re-ranking retrieved documents with Claude

A retrieval pipeline finds the text chunks that are most likely to answer a user's question. In hybrid search, two indexes are queried, a vector index and a BM25 index, and their results are merged into one list. Re-ranking is a post-processing technique that comes after this point. The merged list is not handed back directly. It is passed through a large language model (LLM), such as Claude, which reorders the candidates, and this can significantly improve retrieval accuracy.

The Claude Academy course on Claude with Google Cloud's Vertex AI describes the process in four steps:

1. Run the existing hybrid search over the vector and BM25 indexes.
2. Merge the two sets of results as before.
3. Send the merged results to Claude together with a re-ranking prompt.
4. Receive a reordered list of the most relevant documents.

The first two steps are the pipeline that already exists, so re-ranking extends hybrid search and does not replace it.

The accuracy gain comes from what the LLM can take into account. Pure similarity scores capture context and intent less well than a language model that reads the question alongside the candidates. Two costs come with the gain. Latency rises because the application has to wait for an additional LLM call to complete, and spending rises because every search now involves an LLM API call. For many applications the better accuracy justifies both, especially when precise retrieval is critical to the use case.